# Troubleshooting: the built-in browser in Claude Desktop on third-party (3P)

**The Browser pane is missing, although `builtinBrowserEnabled` is `true` on the device.** Check whether the device uses a bootstrap server. If it does, a device-only value has no effect and the browser stays off. Add the key to the configuration that the server returns, then restart Claude Desktop.

**The user can browse a site, but Claude can't read it or act on it.** This is what happens when the app can't complete its site safety check. Confirm that the firewall allows `releases.claude.com`.

**The approval question offers Allow once, not Allow for this session.** **Allow for this session** approves a site within one session for up to 24 hours. From Claude Desktop 19.28495.1, it takes the place of **Allow once** in the question about most sites, in a Code session on the device. Check the app version, the kind of session, and `mcpPersistentAlwaysAllowEnabled`. Where that key is `false`, the question offers **Allow once**, which covers only the current page.

**A Code session's tabs didn't come back.** Tab restoration needs Claude Desktop 20.3155.0 or later, which stores the open tabs encrypted on the device. They return if the user opens that session's pane again within 7 days. The app keeps tabs under the default **Keep cookies** setting in the pane's menu, but not after the user selects **Until quit**. It also doesn't keep them in a HIPAA-ready organization on the Enterprise Admin Console.